**Interface copy brief: three screens that appear while Claude's request waits**

Designers working on sign-up from a Claude connector need three intermediate screens. The flow uses signing in with Claude (beta): Claude asks your authorization server for access to a person's account, your server saves that request, and then it sends its own sign-in request to `auth.claude.com`. Three outcomes leave Claude's request saved, and each one needs a screen.

| Screen | Trigger | Required control |
| --- | --- | --- |
| Log in to your existing account | The email address matches an account that requires a login first | A new login |
| Login page | Your sign-in request returned `access_denied` | A way to cancel |
| Try again | Your sign-in request failed for any other reason | A retry |

**Existing account.** The copy should point the person to the matching account, because only a login to that account links it and continues to the permission screen (the page where the person allows Claude access). If they log in to a different account, the server doesn't link it.

**Login page.** Arriving here isn't the end of the flow. The person can choose another login option. The cancel control is what makes the server redirect to Claude with `error=access_denied`, so nothing is reported to Claude until it's used.

**Try again.** The retry comes before any error report. When the sign-in request still fails, the server redirects with `error=server_error`.

Both error redirects use the `redirect_uri` and `state` from Claude's request. All three screens might open in a small browser window or a phone's browser, so they need to work at that size.